**The README's role in the plugin security scan**

A plugin's README is where its developer makes the plugin's behavior visible before the Claude plugin directory's security scan, which looks for behavior that a plugin doesn't disclose. The README should describe everything the plugin runs, everything it sends, and everything it fetches. Disclosure has a limit, though: a complete README doesn't make a behavior allowed. What a plugin is allowed to do is set by the Anthropic Software Directory Policy, which every plugin in the directory has to follow.